**Q: What exactly does the probe run?**

In the baseline step of Anthropic's single-agent-loop-kit skill, the probe is a small trial before the full baseline run. It uses two tasks from the eval: the cheapest one and the one expected to be heaviest. They run as their own variant, named `probe`, so their results stay apart from the `baseline` variant. The cheap task gets two reps (repeated runs) and the heavy task gets one. To choose the heavy task, Claude consults the inventory, whose `context_read` column says which agent reads the most. That agent's tasks are the heavy ones.